The team behind an automated bug-fixing agent tightens the output limit on every Claude API request. Their dashboard shows spend per attempt falling, and they are ready to report a saving.

The figure to check first is cost per solved task. Anthropic measured the effect of a tight `max_tokens` cap, the limit on response length, in its own coding runs. The cap cut off a large share of attempts, and few of those attempts were solved. Capped runs did spend less per attempt, but they bought proportionally fewer solves, so cost per solved task did not improve.

The team should divide total spend by the number of bugs actually fixed, counting truncated attempts as money spent. Those attempts are identifiable by `stop_reason: "max_tokens"`. For agentic work like this, `max_tokens` belongs at 64,000, unless the Effort documentation recommends a different value for the target model.